**Q: Test setup failed for a customer's S3 bucket, and their trust policy contains `o-xxxxxxxxxx`. They say they lifted it from Anthropic's published Terraform file. What went wrong?**

`o-xxxxxxxxxx` is a placeholder. The review copies of the Enterprise Frontier Safeguards (EFS) CloudFormation template and Terraform file in Anthropic's documentation show it in place of Anthropic's AWS organization ID, and a setup made from those copies fails **Test setup**.

Neither copy should be deployed, and no trust policy should be taken from either one. The mistake is easy to make because both files have headers that explain how to deploy, but the copies are meant only for reviewing each role's policy.

Have the customer run only the file from the Create in AWS step of the **Connect storage** dialog box.